**Where the Claude Desktop restart keys go**

`installedUpdateEnforcementEnabled` and `installedUpdateEnforcementHours` control Claude Desktop's automatic restart into a newer installed version in third-party (3P) deployments: the first turns it on and the second sets the wait. Set them in the same place as `disableAutoUpdates`, such as the same MDM (mobile device management) profile or configuration file. If an MDM profile that sets only app-behavior keys sets `installedUpdateEnforcementHours`, the device ignores `installedUpdateEnforcementEnabled` from every other source, such as a configuration file or a bootstrap server. That profile must therefore set `installedUpdateEnforcementEnabled` too.